**Q: Before I lean on the SDK's thread helper: should I expect it to fix up or update async tool results when it rebuilds a thread?**

No. When the helper for message threads (Messages API beta, `message-threads-2026-08-12`) replays, meaning it sends the full conversation again in a new thread, async tool results go out unchanged. That holds for a running result, sent for a call still in progress, and for a late result, sent after the call finishes. Each is resent as your code sent it.

Messages from a failed call are the part to watch. If a helper call fails before a response starts, which includes an API error, the helper drops the messages you passed to that call, and you need to send them again.